A solo general counsel finds an issue and cannot tell whether it must be resolved before the deal closes or can be promised for afterward. He is tempted to leave it off the task list. The diligence-issue-extraction skill in Anthropic's claude-for-legal corporate-legal plugin calls this the gray zone: a finding that might need a closing action or might be a post-closing covenant. It tells Claude to hand such findings to the closing-checklist skill with a flag, since closing-checklist can drop the item if the purchase agreement says otherwise. The stated reasoning is: "Under-handoff is a one-way door; over-handoff is corrected in review." An extra flagged item can be removed later, while an omitted one never reaches the checklist.